**Q: The people wiring up our agents never see the infrastructure. How will they tell one MCP tunnel from another when attaching servers?**

They see the tunnel's name. It identifies the tunnel in the agent MCP server picker, and also in the tunnel list and on the tunnel's detail page in the Claude Console, so a label such as "billing-tools" helps them choose.

You set the name at creation, and it is required. On the **MCP tunnels** page, click **New tunnel** and type the name in the **Create tunnel** dialog box. Clicking **Create tunnel** makes the Console provision the tunnel and open its detail page. A tunnel doesn't appear in the agent picker until a CA certificate is registered on it. MCP tunnels on Claude Platform are in research preview.